Brava Security ingests the Claude activity feed through the Claude Compliance API and turns it into security telemetry. It routes that telemetry into an organization's existing SIEM (security information and event management system), data lake, and archive, and makes it searchable for investigation. One feed then powers monitoring, insider risk, retention, and governance with no custom collectors. The Compliance API provides activity feed events for both Claude Enterprise and Claude Platform.